**Bedrock InvokeModel plus `computer_20251124`: where does the beta flag go?**

Put it in the request body. When you use this beta version of Claude's computer use tool through Amazon Bedrock's InvokeModel API (`bedrock-runtime`), `computer-use-2025-11-24` belongs in an array named `anthropic_beta` and is not sent as a header. The relevant fragment of the body looks like this:

```json
{
  "anthropic_beta": ["computer-use-2025-11-24"]
}
```

Note the underscore in `anthropic_beta`, which differs from the hyphenated `anthropic-beta` header name. If you're porting code that set the header, move the value into this array. As with the header, the value has to be present on every request that uses `computer_20251124`.